A reporter is researching a story that touches a lesser-known blockchain. She sees that a Claude plugin covers "35+ more" EVM networks beyond the handful it names, and she wants to know where to begin before asking about balances or transactions on any one of them.

In the BlockchainQuery plugin from the Claude marketplace, most listed tools carry a prefix that ties them to a protocol: `evm_`, `solana_`, `cosmos_` or `sui_`. Two listed tools have no such prefix and are not tied to one protocol:

```
list_chains
get_chain_info
```

These two come first in BlockchainQuery's tool list, and their names refer to chains in general: listing chains and getting information about a chain. They are the tools that fit her opening question, while protocol-specific ones such as `evm_get_balance` fit the later lookups.